Amara has inherited a large folder of .cs files from a colleague who left the museum's digital team. She needs to find her way around unfamiliar classes, learn what methods do, spot mistakes as she edits and tidy up some messy parts.

The C# LSP plugin for Claude Code covers each of these needs for .cs files, the source files of C#. It enables five capabilities: intelligent code completion, real-time diagnostics, symbol navigation, hover documentation and refactoring. Symbol navigation helps her move among the named pieces of the code, hover documentation helps her read about them, diagnostics report problems as she works, and refactoring supports the cleanup. These capabilities are powered by the Roslyn-based csharp-ls language server, so Amara installs that server along with the plugin before opening the project.